**The `source` field and the `directory` value**

The `source` field of a plugin marketplace says where its Plugins come from. List Plugin Marketplaces, in the Plugins API for Claude Enterprise organizations, lists `manual` marketplaces, whose Plugins are uploaded, and `github`, `gitlab` or `public_git` marketplaces, whose Plugins are synchronized from a Git repository. A value the API does not yet name is returned as stored. Anthropic's sample response contains this line:

```json
"source": "directory"
```

The endpoint never actually lists `directory`, which is Anthropic's own catalog.